**Which environment variable does the PHP Foundry client read?**

*I exported `ANTHROPIC_API_KEY` like I always do and expected Microsoft Foundry to use it. I also planned to call the factory method with no arguments. Am I off on either point?*

On both. In the Anthropic PHP SDK, `Foundry\Client` reads its key from `ANTHROPIC_FOUNDRY_API_KEY`, so put your Foundry key there. The client also has to be told where to connect: either `baseUrl` or `resource` is required. Here is the `baseUrl` form:

```php
use Anthropic\Foundry;

$client = Foundry\Client::fromEnvironment(
    baseUrl: 'https://<resource>.services.ai.azure.com/anthropic/v1',
);
```

Swap the `<resource>` placeholder for the name of your own resource. You were right to plan on the factory method, because the class has a private constructor and can't be created with `new Foundry\Client()`.